Two cofounders of a used-camera marketplace argue over where to log in. One has always typed console.anthropic.com, the other uses platform.claude.com, and they wonder whether they have been looking at two separate products.

It was one console throughout. In the rebrand of September 16, 2025, Anthropic Console became Claude Console, with platform.claude.com as its address. The announcement set a transition period: Claude Console would be available at both URLs until January 12, 2026, after which console.anthropic.com would redirect automatically to platform.claude.com. The redirect took effect on January 12, 2026, and existing bookmarks and links kept working through it.

For the team's shared notes, the address to record is platform.claude.com and the name is Claude Console. Their API code needed no edit, since endpoints, headers, environment variables, and SDKs stayed the same.